The `modernize-preflight` command of the code-modernization plugin for Claude Code calls a failed smoke test (its trial compile or build on the real code) its most valuable output. Claude is told to report the actual error and diagnose it, for example a missing copybook or include path, a missing dialect flag, or a dependency the standard feed cannot resolve. Level 2 of the test, building one whole small project, may be impossible when there is no build system or a mainframe stack has no local runtime. That is a fact, not a failure, and equivalence checking then falls back to recorded traces.